Diego does test automation at an insurance software firm. He wants Claude to click through a desktop application and a web portal, and he also wants to work with uploaded files and packaged skills. His C# project has been on version 0.11.0 of its Claude library for Amazon Bedrock since the summer.

One release covered all of this. Version 0.12.0 of the Anthropic C# SDK's Anthropic.Bedrock package, released on 2026-08-19, marked the Files API and the Skills API as GA, short for generally available. The same version added two toolsets, one for computer use and one for browser use. Diego's desktop application points to the computer use toolset and his web portal to the browser use toolset. His first step is to update Anthropic.Bedrock from 0.11.0 to 0.12.0 or later.